Short chapters score well in the tests for a book-translation service on the Claude API, but the longest ones fail for leaving out their endings. The developer suspects the model of quitting early and adds "finish the whole chapter" to the prompt.

Token limits deserve a check first. For any eval, compare the longest prompt and the longest plausible correct answer against the configured context window and `max_tokens`, the cap on response length. Here that means measuring the biggest chapter and its expected full translation, then confirming that the limits won't clip either.

Truncation is easy to misread as the model choosing to stop. For that reason the eval must surface a clipped response as `status: truncated` and not as a wrong answer. That label would have shown the developer which long chapters ran into a limit.